Group-level plugin overrides on Claude Enterprise plans persist when a GitHub- or GitLab-connected marketplace is re-synced. They are kept even if a sync removes the plugin, and they apply again if a plugin with the same name is later added to that marketplace. Deleting a group, for example from the identity provider, removes its overrides from every plugin. Its former members return to the org-wide setting unless another of their groups has its own.